**Question:** A customer on our platform wants their Access Transparency records, especially any for their Sealed Safety Data. Where do those show up?

**Answer:** Access Transparency records are delivered to your platform's Compliance API Activity Feed. They don't go directly to the customers you serve with Enterprise Frontier Safeguards (EFS), so your feed is the place to check.

For the second part of the request, there's nothing to find. On Claude Platform, there is currently no Access Transparency record for safety data held in a bucket, which means your customers' Sealed Safety Data has no such records. Tell the customer that these records aren't currently produced for that data, so their absence isn't read as a delivery problem.